Email addresses can show up in an organization's telemetry backend when Claude Code exports OpenTelemetry data from sessions authenticated through OAuth. Anthropic never receives the address this way, because the only destination is the OTel endpoint the organization configured. An organization that would rather not keep it should filter or redact it in the backend, where the attribute to target is `user.email`.